**Why the first request is processed in full**

A developer sends Claude a long text to summarize on Amazon Bedrock, with a cache point (the part marking the end of cacheable content) after the text. Nothing is stored yet, so Claude works through everything and saves its work up to the marker. When the same text arrives again, Claude skips that processing and fetches the saved result. This write-then-read sequence is the two-phase pattern of prompt caching: the first request fills the cache, and later matching ones use it.